**The connection dropped mid-refresh**

Your app sent a customer's refresh token to `auth.claude.com`, and then the network failed or a `500` came back. The token may already be replaced, which starts a 30-second limit at a moment you can't observe. Measure from the first request, leave time for delivery, and resend immediately, once. New tokens in the reply become the only ones you store and use. Anything else, silence, or running out of time means no further send and relinking the customer. Linked billing (Claude Platform OAuth, beta) prescribes this for every `5xx` except a `503` refusal with `retry-after` and top-level `"type": "error"`.